Two situations call for something other than discovery when an OIDC provider is registered as a Workload Identity Federation issuer through the Claude Admin API. In the first, the developer wants to name the JWKS endpoint that holds the signing keys directly, and sets the issuer's `jwks` field to `{"type": "explicit_url", "url": "..."}`. In the second, the provider cannot be reached over the public internet, so the keys themselves are uploaded to Anthropic. For that case, `jwks` takes the form `{"type": "inline", "keys": [...]}`.